**Q: A colleague told me you can't enforce Telemetry headers in Claude for Government because the value gets hidden once you save it. Is he right?**

He is describing something that has changed. Some Claude for Government settings hide their values after saving, and Telemetry headers is one example. Claude for Government release 2026.09.16.1 added the option to enforce such settings from the Admin Console. The option was added for settings whose values are hidden after saving as a category, with Telemetry headers named as one case, so a hidden value does not by itself keep you from enforcing the setting.